An estimator who asks Claude for "just a ballpark" while a required rate is still unset should expect a refusal. Multiplying standard cost or last year's sell price by the quantity would yield a figure, but it would be a price reached by a side door, and a figure written on the page ends up being quoted. So no unit price and no total for the job quantity appear from either basis until the rate is set. The rule belongs to the quote-build skill of the Claude for Manufacturing plugin.